# Worked example: a database, Slack, and Claude Code

A team wants Claude Code to query its database and post updates to Slack. Three extensions share the job.

**Connection: MCP.** MCP is a protocol for connecting Claude to external services. The team adds an MCP server for the database and another for Slack. Each server gives Claude purpose-built tools and data access for its system, and each handles the connection and authentication itself. Browser control is another example of what MCP can provide.

**Know-how: skills.** Having a query tool does not tell Claude which tables matter or how the team likes its messages laid out. Skills supply knowledge, workflows, and reference material, including how to use MCP tools effectively, so the team writes two:

1. A skill containing the database schema and the team's query patterns. This is a reference skill, meaning knowledge that Claude uses throughout the session.
2. A `/post-to-slack` workflow containing the team's message formatting rules. This is an action skill, meaning it tells Claude to do something specific.

**Standing rules: CLAUDE.md.** One teammate suggests pasting the schema into CLAUDE.md, the file Claude Code loads automatically every session. The team decides against it because the schema is needed only some of the time, and a skill loads on demand. The Slack workflow would not work there either, since CLAUDE.md cannot trigger workflows and a skill can be triggered with `/<name>`. What stays in CLAUDE.md is what Claude should always know: coding conventions, build commands, project structure, and "never do X" rules.

When a developer later types `/post-to-slack`, the skill provides the formatting rules and the Slack MCP server provides the tool that posts the message.